When a Windows removal script for the closed Claude Science desktop app is meant to delete the member's work permanently, along with the program and `%LOCALAPPDATA%\ClaudeScience`, the flag that does so is `--purge`.

```
claude-science uninstall --purge
```

A script that should preserve the member's work must omit that flag, since an uninstall without it keeps the data directory and `%LOCALAPPDATA%\ClaudeScience`.